**Components that stop updating in real time**

Custom components in the email agent demo from anthropics/claude-agent-sdk-demos normally reflect state changes as they propagate via WebSocket. When the display stays stale, begin by confirming that the WebSocket connection is still active. Open the browser console next and see whether it reports any WebSocket errors. The last check is on the backend: open `server.ts` and confirm that it initializes the state management class, `UIStateManager`.